**Q: We'd like a fresh sandbox for every Managed Agents session, which gets thrown away afterwards. What should the sandbox actually start? The polling command seems wrong, since it goes looking for more work.**

Your instinct is correct. For self-hosted Claude Managed Agents (beta), the `ant` CLI has a separate command for this case:

```bash
ant beta:worker run
```

It handles one session that has already been claimed and then exits, which makes it the intended entrypoint for a per-session sandbox. Claiming is the job of `ant beta:worker poll`, which takes work items from the environment's queue. To combine the two, run the poller with `--on-work` pointing to your script, and have that script start a sandbox whose entrypoint is `ant beta:worker run`.